Not every failure on a message thread, the Messages API beta that stores a conversation server-side, is answered by opening another thread. For one error, code that sends `thread` by hand flips a flag off for good, resends the current turn with no `thread` field, and keeps all later turns of that conversation unthreaded. The reaction is identical whether the failing request was of type `create` or `continue`. The code that prompts it is `thread_unsupported_request`.